On Claude Platform on AWS, a scheduled run in Managed Agents (beta) starts its session by acting as a role in your account. What the role may do is covered by three permissions: `sts:GetWebIdentityToken`, `sts:TagGetWebIdentityToken`, and `aws-external-anthropic:CreateSession`. Who may take on the role is covered by the trust policy, which grants `sts:SetSourceIdentity` and `sts:AssumeRole` to the service principal `aws-external-anthropic.amazonaws.com`.